`executeTrade` is the single `@Transactional` method in the illustrative monolith code of Anthropic's Code Modernization Playbook. It mixes order validation, risk calculation through a VaR check against the account limit, order insertion and synchronous settlement. A code comment identifies the settlement step as the cause of bottlenecks.

```java
  @Transactional
  public TradeResult executeTrade(TradeRequest request) {
    // Order validation mixed with risk checks
    if (!validateOrder(request)) {
      return TradeResult.rejected("Invalid order");
    }

    // Risk calculation embedded in order flow
    RiskMetrics risk = calculateRisk(request, currentPosition);
    if (risk.getVaR() > getAccountLimit(request.getAccountId())) {
      return TradeResult.rejected("Risk limit exceeded");
    }

    // Settlement logic intertwined with order execution
    Order order = new Order(request);
    db.insert("INSERT INTO orders VALUES (?)", order);

    // Synchronous settlement causing bottlenecks
    Settlement settlement = settlementProcessor.process(order);

    return TradeResult.success(order.getId());
  }
```